**`ANTHROPIC_API_KEY` and `ANTHROPIC_AUTH_TOKEN` with `ant` v2.0.0**

`ANTHROPIC_API_KEY` supplies an API key to v2.0.0 of `ant`, the Claude API CLI; `--api-key-stdin` and `ant auth login` are the alternatives. `ANTHROPIC_AUTH_TOKEN` supplies an authentication token, with `--auth-token-stdin` as its alternative.

```bash
export ANTHROPIC_API_KEY="$KEY"
ant models list
```

These variable names are also how the CLI labels the credentials in `ant auth status`, in the first-run prompt of `ant apply`, and in the note about multiple authentication sources. The former prefixes `--api-key /` and `--auth-token /` are gone from that output.